**How do I figure out the technical requirements for a Claude support bot when nobody on my team has built one?**

Start from the conversation. Outline an ideal customer interaction that defines how and when you expect the customer to interact with Claude, and that outline will help determine what the solution needs technically. In Anthropic's car insurance example, the outline includes a customer asking for a quote, and Claude's steps there involve requesting a quote generation API tool. You might also find it useful to write the real words of each turn rather than summaries. Doing so gives you a sense of the ideal tone, the response length and the level of detail you want from Claude.